"Container," in the vocabulary of Claude Managed Agents (beta), means the workspace provisioned for one session, where a session is a run of a saved agent config. Its job is tool execution: bash commands, file operations and code are carried out inside it. The container does not host the agent loop, which runs on Anthropic's orchestration layer. A second session gets a container of its own, since provisioning happens per session.